**How does the Gong access key get attached to Claude's requests in Claude Tag? Is it sitting inside the sandbox Claude works in?**

It's added outside the sandbox. For the Gong connector in Claude Tag, a component called the Agent Proxy injects the credential at the network boundary. When Claude calls Gong's HTTP API, the proxy attaches the HTTP Basic credential, the access key and access key secret that the admin entered in the connect form, at that boundary and not from within the sandbox. The credential is Claude's own, generated by a Gong technical admin, not a person's login.